**Catching MCP problems in a Claude Code plugin**

A plugin's `.mcp.json` can contain entries that get dropped without any message when they load. It can also point at insecure URLs or use `${user_config.*}` references that were never declared. Plugin authors can surface all three issues with one command, `claude plugin validate`, which started checking MCP (Model Context Protocol) servers in Claude Code 2.1.281, released September 23, 2026.